# How Claude Desktop on 3P configures a Code session

Code in Claude Desktop on third-party (3P) is Claude Code embedded in the desktop app. The engine is the one that the standalone CLI runs, and a graphical session manager sits on top of it. Code inherits the Claude Desktop on 3P configuration automatically.

The inheritance happens when a session starts. The app translates its configuration keys into the equivalent Claude Code settings and hands them to the new session. An administrator therefore configures one profile, and the Claude tab and the Code tab both honor it.

A key travels to Claude Code along one of two paths.

| Path | Example keys | How the key arrives | Effect of Claude Code's own managed settings |
|---|---|---|---|
| Always applied | Inference provider, models | Passed directly to the Claude Code process | Unaffected, although some always-applied keys have exceptions |
| Applied as managed policy | The sandbox's folder and network limits | Supplied as policy | Can replace the policy |

"Claude Code's own managed settings" means configuration that an administrator deploys to Claude Code directly, such as a `managed-settings.json` file. The two paths explain why a session that has such a file can use the provider and models from Claude Desktop while it lacks Claude Desktop's sandbox limits.

The managed policy path has further conditions. The limits on shell commands depend on where the sandbox runs and on what runs outside it. The sandbox can also hide saved logins. Server-managed settings, a Claude apps gateway, and a `policyHelper` work differently from these common cases.